To give an agent in Claude Managed Agents (beta) expertise that you wrote yourself, place a `SKILL.md` file in a directory, add whatever supporting files it needs, and upload the contents to your workspace as individual files or as one zip archive. The result is a custom skill. Keep the `skill_*` ID returned at creation, because attaching the skill to an agent depends on referencing it.